# Proposal writing that scores, compared with writing that does not

The drafting reference of grant-rfp-writer, a skill in Anthropic's Small Business plugin, separates stronger from weaker grant and RFP prose on several points.

| Point | Weaker | Stronger |
|---|---|---|
| Question | Answers an adjacent question well | Answers the one asked, checked literally after drafting |
| Evidence | Adjectives | Numbers with sources |
| Vocabulary | The writer's own paraphrase | The evaluation criterion's phrase |
| Length | Over the limit, or padded | Within the limit exactly, and tight |

**Question.** Polished text aimed at a neighboring question is, by the reference's account, the single most common scoring failure. The remedy is to re-read the requirement once the draft exists.

**Evidence.** The reference compares two sentences. "We have extensive experience serving at-risk youth" scores below "Since 2019 we have served 380 students annually across four school districts, with 71% advancing two grade levels in reading within twelve months." The second gives a date, counts and a measured outcome. The rule is stated flatly: "Numbers with sources beat adjectives, always."

**Vocabulary.** Because evaluators work from a scoring sheet and often move fast, the skill tells Claude to mirror their language. A criterion asking for "demonstrated experience with occupied-facility work" should find those words in the response. The reference regards this as courtesy rather than a trick.

**Length.** Over-length responses get truncated or rejected, so the page limit constrains what can be included, and choosing cuts is part of the work. Padding carries its own cost. Evaluators read many proposals in one sitting, a tight response that meets the criteria is more pleasant to score, and the reference says that "pleasantness at hour six of scoring is worth real points."